**Our onboarding materials go stale whenever benefits change. If Claude Docs writes the guide, do I need to circulate a new link after each update?**

You don't, going by the example on Anthropic's Artifacts page. There, Claude Docs builds a Field Ops onboarding guide from the benefits deck and process docs already stored in the user's Google Drive. The prompt asks for the owner and status of each step to be shown. When the benefits deck changes later, the user asks Claude to update the guide, so the update follows a request from the user. After the revision, everyone keeps the same link they already had.